**Batch rates for Opus?**

They fall into two tiers among the models from Claude Opus 4.5 onward. All figures below apply to the Message Batches API, which runs Claude Messages requests asynchronously at half the standard price, and MTok means one million tokens.

| Models | Batch input | Batch output |
| --- | --- | --- |
| Claude Opus 5.6, Claude Opus 5.5 | $2 / MTok | $10 / MTok |
| Claude Opus 5, 4.8, 4.7, 4.6, 4.5 | $2.50 / MTok | $12.50 / MTok |

Notice where the boundary sits: Claude Opus 5 is priced with the 4.x models, and the lower rate starts at Opus 5.5. A batch with 10 million input tokens and 2 million output tokens costs $40 on Opus 5.6 and $50 on Opus 4.8.